Duplicate transcripts keep turning up at an archive-digitisation service. Its wrapper starts a fresh agent session at the first sign of interruption, and then the original session finishes the same box of letters anyway.

The wrapper is misreading the lifecycle events of Claude Managed Agents. `session.status_rescheduled` means that the session is (re)scheduling after a retryable error and is ready to be picked up by the orchestration system. The session is still alive, so launching a replacement repeats its work. `session.status_running` means that the session has started running and the agent is actively working, which is the signal to show "in progress". `session.error` reports that an error occurred during processing and is worth recording for diagnosis.

The event that does mark a session as ended and irreversibly unusable is a different one, `session.status_terminated`, and it is emitted on completion as well as on error.